**Q: Okay, flipping things around: if another participant wants to move *my* camera, how does my Zoom Meeting SDK app find out, and how does it say yes or no?**

Incoming requests arrive in `onCameraControlRequestReceived`, a callback of the `IMeetingVideoCtrlEvent` interface. It receives a user ID, a request type and a handler object. As the Zoom plugin's Windows Meeting SDK guide shows, `CameraControlRequestType_RequestControl` means someone wants to control your camera, and the app answers with `pHandler->Approve()` or `pHandler->Decline()`. The type `CameraControlRequestType_GiveUpControl` means that user released control of your camera.

```cpp
void onCameraControlRequestReceived(
    unsigned int userId,
    CameraControlRequestType requestType,
    ICameraControlRequestHandler* pHandler) override
{
    if (requestType == CameraControlRequestType_RequestControl) {
        pHandler->Approve();  // or pHandler->Decline();
    } else if (requestType == CameraControlRequestType_GiveUpControl) {
        // User released control of our camera
    }
}
```